**Q: How much say do I keep once multi-agent is enabled in Claude Managed Agents? I don't want it calling just any agent.**

Control is divided between you and the agent. Your part is deciding which approaches the agent can use: subagents that it delegates to, dynamic workflows (programs it writes to run many agents in the background), and an advisor model that it consults. You can also limit the agent to agents that you list. These choices go in the `multiagent` block of the agent's definition.

The agent's part is timing: it determines when to use what you allowed. You can guide that choice by stating in the system prompt when a workflow run should be used. Multiagent orchestration is in beta; on Amazon Bedrock, the block takes only the `coordinator` type and advisor models are unavailable.